**Q: I'd rather not add `inference_geo="us"` to dozens of Claude API calls. Is there a way to set it once, and could one call still do something different?**

Set `default_inference_geo` on the workspace. It names the geography for model inference that applies whenever a request leaves out `inference_geo`.

The default must be one of the geos in the workspace's `allowed_inference_geos` list. It is also only a fallback, so a request can override it with any other allowed geo.

Suppose a workspace allows `"us"` and `"global"` and defaults to `"us"`. Calls without the parameter run in the US, and a call that sends `inference_geo: "global"` may run in any available geography.

This setting can't be changed on Claude Models on Google Cloud (Anthropic managed), where the default is always `"global"`.